Section 8, headed Notification, is the final section of the Individual Contributor License Agreement v2.2 for the Anthropic Terraform project. In it the contributor agrees to notify Anthropic, PBC of any facts or circumstances they become aware of that would make the representations they gave in the agreement inaccurate in any respect. Those representations include being legally entitled to grant the license and each Contribution being the contributor's original creation.